**Our app has a `lookup_order` function that Claude calls, and our own backend runs it. Does Anthropic add a surcharge each time that happens?**

There is no surcharge. A function that your application runs is a client-side tool, and a Claude API request that involves one is priced the same way as any other Claude API request: by its input and output tokens. The tool's definition, Claude's call and your result all add tokens, but the call has no separate fee.

Server-side tools, which run on Anthropic's infrastructure, work differently. They can bring extra charges that depend on how they are used. Web search is an example: it is charged for each search performed.